Monitoring transactions day to day, handing transaction data to an external party, supplying a downstream system or exporting a filtered ledger are the four jobs the TRES Finance report catalog assigns to one report. Its key columns record the Timestamp, the Sender Address and Receiver Address, the Token Amount and Fiat Value, and then Classification, Chain, TX Hash, Wallet Name, Sub Type and Is Internal. In TRES Finance, this export is the Transaction Ledger.